**How do I call the evaluator in cwc-long-running-agents, and what happens on a fail?**

Invoke it from your wrapper script with the `--agent` flag and a review prompt of your own:

```bash
claude --agent evaluator -p "<review prompt>"
```

The evaluator is the review subagent that the anthropics/cwc-long-running-agents repository defines in `agents/evaluator.md`. It answers `PASS` or `NEEDS_WORK` with specific findings. When the verdict is `NEEDS_WORK`, those findings become the starting prompt for the next builder session, and that step closes the build/evaluate/rebuild loop. The README leaves the handling of the verdict to you: "what your loop does with the verdict is up to you."